**The `Bedrock` row isn't `(active)`: what to clear**

You gave the latest `ant` CLI a region for Amazon Bedrock's `bedrock-runtime` endpoint, but the status output doesn't mark `Bedrock` as `(active)`. Look for anything with higher precedence than the region: `ANTHROPIC_API_KEY`, `ANTHROPIC_AUTH_TOKEN`, a profile from `ANTHROPIC_PROFILE` or `--profile`, Workload Identity Federation variables, or another cloud platform's settings. Each can send the request elsewhere.

```bash
unset ANTHROPIC_API_KEY ANTHROPIC_AUTH_TOKEN ANTHROPIC_PROFILE
export ANTHROPIC_BEDROCK_REGION=us-west-2
ant auth status
```

Make sure too that the check used the same region setting as your requests, whether that is `ANTHROPIC_BEDROCK_REGION` or `--bedrock-region`. The command that reports the result is `ant auth status`.